**I keep seeing smart reports, in-app surveys and pooled group budgets mentioned together for Claude Enterprise. What ties them together?**

Anthropic's framing, in its October 28, 2026 announcement, was that members of many organizations have already identified the work that Claude can unlock, and the next step is expanding that work to every team. Each of the three Claude Enterprise features covers one part of that step. Smart reports show what the work is and where it is happening. In-app surveys capture members' feedback about how Claude is enabling them to do new work. Pooled group budgets handle the spending side by letting admins set one shared budget per team.